**There's a noticeable gap in our logs between a workflow run appearing and it actually doing anything. Bug?**

No, a gap there is normal. In Claude Managed Agents (beta), `workflow_run.created` announces a new dynamic workflow run, with its id, name and phases, but execution has not necessarily begun. A status event follows it. `workflow_run.status_running` is sent when the run starts to execute, and that can be a while after creation.

Your code also shouldn't assume that running is the first status. A run that is idle (paused) from the start might send `workflow_run.status_idle` before any `workflow_run.status_running`. A practical approach is to show the run as pending on `created` and switch to whichever status event arrives next.